Maya, a frontend developer with a sore wrist, speaks her prompts to Claude Code in VS Code instead of typing them. One morning her words stop appearing and she sees `Dictation error: The speech service refused the connection`. She restarts her headset twice, which tells her nothing.

The place to look is the Claude Code log in VS Code. Maya opens the Command Palette, runs **Claude Code: Show Logs**, and searches the output for `Speech-to-text`. That search takes her to the entries about the speech service.

Two sibling messages in VS Code call for the same steps: `Dictation error: The connection to the speech service was lost` and `Dictation error: Couldn't connect to the speech service`. Whichever of the three appears, the command is **Claude Code: Show Logs** and the search term is `Speech-to-text`.